Diego runs a fiction-writing service with two wishes: long chapters should finish in one call, and a declined request should get another try. His plan is to list two middlewares on the same client in the Anthropic Ruby SDK.

That pairing is not available. `BetaAutoResumeMiddleware`, the beta middleware that finishes turns that stop early, cannot be combined with `BetaRefusalFallbackMiddleware`. Diego keeps the first one on the client:

```ruby
client = Anthropic::Client.new(middleware: [Anthropic::BetaAutoResumeMiddleware.new(max_resumes: 3)])
```

Refusals are then handled with the `fallbacks` request param, where that param is available. Two conditions come with it. Fallbacks are not tried once a turn resumes. And with auto-resume on, a fallback model starts the text again instead of continuing it, so text that came before a `fallback` block can be repeated after it.